An Owner's account that might be exposed is handled in one of two ways once a "This is a beta tunnel" research preview MCP tunnel in Claude Enterprise has been archived after a leak. Only the first case that applies is followed. When no private key, cluster, or host is in question, you secure that account and check each tunnel. When any one of those three might be exposed, that case takes priority and takes in the account too: carry out the compromised MCP tunnel response.